Halfway through planning an upgrade, a team lead's coding agent tries to open Zoom's release notes and gets a "page not found" error. The lead wants to know what the agent is supposed to do next.

The SDK Upgrade Guide in the partner-built Zoom plugin, in Anthropic's knowledge-work-plugins GitHub repository, has a note addressed to LLMs and agents for this case. If the Zoom changelog URLs, such as https://developers.zoom.us/changelog/, return 404 or have moved, the agent should perform a web search for "zoom developer changelog" or "zoom sdk changelog" to find the current location.

The reason given is that Zoom occasionally restructures its documentation, so a saved link can stop working. The guide says the changelog must be checked before any Meeting SDK or Video SDK upgrade, and the search is how an agent finds it again.